An instructor preparing a Saturday coding class has started inventing fake customers and complaints in a spreadsheet so that her students have something for a ticket-handling agent to work on. After an hour she has five rows and no help articles.

She can drop the spreadsheet and use the customer-support breakout in Anthropic's agent-sdk-workshop repository, an exercise in building a tier-1 support agent. It comes with mock data of three kinds: a knowledge base with documented fixes, customer records with plan tiers and history, and the full ticket threads. These pieces connect to each other. On the billing ticket T-1050, for example, the customer's account is past-due, and the knowledge-base article `kb-duplicate-charges` covers that case. Students start the exercise from the repository root with `./workshop breakout customer-support`.